**Why a session can stop over web settings that the API already accepted**

Acceptance of a web tool setting at create or update time is not final in Claude Managed Agents (beta). The configuration for `web_search` and `web_fetch`, such as a domain list, gets another check when a session initializes the tool for the first time. A setting may have become invalid in the meantime. In that case the session does not try again on its own: it returns to `idle`, and the developer learns of the failure through a `session.error` event.